/draft-content is one of the commands in the Marketing plugin for Claude. It drafts six kinds of marketing material: blog posts, social media, email newsletters, landing pages, press releases, and case studies. The drafts come with channel-specific formatting, meaning the layout suits the channel where the piece will appear, and with SEO (search engine optimization) recommendations.